A developer at a media company writes a reminder bot that emails administrators "nobody signed off" whenever a Claude security control shows an empty sign-off record, and stays quiet whenever a record exists. Both rules are unsafe.

The record is the `attestation` field in the Compliance API's Security posture results response. It holds the attestation that the response shows, even while it is not in effect:

```json
"id": "oauth_conditional_access",
"status": "not_attested",
"attestation": {
  "state": "review_due",
  "attested_at": "2026-11-02T09:30:00.008771Z"
}
```

In this abridged entry an object exists, yet the status is `not_attested`. Conversely, `attestation` is `null` while `status` is `descriptive`, `not_applicable`, or `not_evaluated`, and in some other cases, so `null` does not prove that nobody attested. The bot should read `status` and the attestation's `state`, and avoid claiming from a `null` alone that no one signed off.